**Q: My workflow run finished after I'd sent an interrupt. I saw the end event, but the Claude agent never commented on the outcome. Should my client keep waiting?**

Don't wait on it. In Claude Managed Agents (beta), a dynamic workflow run that ends after a `user.interrupt` still sends `workflow_run.status_ended`. What might not come is the agent's turn on the run's ending notice, the turn in which it responds to the run having ended. You have two ways forward: send a `user.message` to the agent, or read the run's `result` yourself in your client.